The office manager at a family-run plumbing company has opened an AI chat window a few times and closed it again, unsure how to get good results. He is looking for somewhere to learn to use AI well, and he would like to know what thinking lies behind the material.

Claude Academy is aimed at that goal. According to Anthropic, it gives users the educational tools they need to learn how to use AI effectively. As for the thinking behind it, Anthropic says that its own approach to teaching and learning influenced Claude Academy's development. The company covers this in a post titled "Anthropic’s approach to teaching and learning AI," which highlights why Anthropic is launching Claude Academy and how that approach shaped it.